**`Task(AgentName)` and `--tools`**

`Task(AgentName)` is the syntax that Claude Code 2.1.0, released on January 7, 2026, introduced for disabling a specific agent. It was accepted in settings.json permissions or through the `--disallowedTools` CLI flag. That version also added support for the `--tools` flag in interactive mode, where it restricts which built-in tools Claude can use during the session.

```
Task(AgentName)
```